The ticketing team at a concert venue switched its internal tool server from plain HTTP to HTTPS, and Reuben has to update the piece that forwards Claude's requests to it.

That piece is the MCP Gateway in MCP Tunnels, the private beta connecting Claude to MCP servers on a private network. Any `https://` route needs at least one of two settings that tell the gateway which certificate authorities to trust upstream:

- `upstream.tls.ca_file` points to a CA bundle for validating upstream TLS and has no default.
- `upstream.tls.include_system_cas` trusts the system CA bundle and defaults to `false`.

Neither is active by default, so changing the URL alone is not enough. One option:

```yaml
routes:
  tickets: https://tickets-mcp.internal:8443
upstream:
  tls:
    include_system_cas: true
```

Setting both is also allowed.